When coding costs run too high, a developer needs to know how much score each saving gives up. In Anthropic's SWE-bench Pro subset runs of September 19 to 20, 2026, paying about 70% of the `high` cost per task meant losing about 2.5 points, and paying about a third meant losing about 8. The first result belongs to Claude Opus 5.5 at `medium`, its default effort level, and the second to the same model at `low` effort.